**Committing the storage template to a repository**

A moving company uses a Claude-based quoting assistant and keeps its infrastructure files in Git. The vendor's developer wants to save the customer time by committing Anthropic's published CloudFormation template to that repository, so that the deploy pipeline creates the bucket.

That template belongs to Enterprise Frontier Safeguards (EFS) on Claude Platform, for the case where the customer holds its own Amazon S3 bucket. The published seven-role copy serves review only: it shows each role's full policy, so the moving company's engineers can read every grant before anything is created. The same limit applies to the published Terraform copy.

The developer can share the copy for reading but should keep it out of the pipeline. The one file the customer runs comes from the **Connect storage** dialog box.